An IT administrator at a regional theater gets a request from the box office staff. They want an AI helper for the whole department, and someone suggests running it through the manager's login. The administrator wonders whose helper it would really be.

Her question is about identity, which the Claude Academy course Building Effective Human-Agent Teams calls one key distinction between two kinds of agent. A single-player agent is an extension of one user and holds that user's credentials, so a helper running under the manager's login is an extension of the manager. A multiplayer agent operates as itself, with its own identity and credentials.

For a department-wide helper, the multiplayer agent matches the request. The administrator can check any candidate by asking whether it acts under its own name and sign-in or under a person's.